**Our district rolled out Claude for Teachers. I tried to make a new personal Claude account with my work email and couldn't. Why?**

Most likely your district has verified its email domain. After that step, new personal Claude accounts can't be created with a district email address.

You don't need to create your own account in this setup. When a school or district sets up Claude for Teachers, teachers are members of a Claude Enterprise organization that the district owns and manages. Sign in with your district login through single sign-on to reach it.